At last quarter's review, a trustee noticed that the slides and the spreadsheet gave different portfolio totals. Emeka, the analyst responsible, had typed the numbers separately into two requests to Claude.

The Claude Cookbook notebook "Claude Skills for financial applications" shows a way for both files to draw on the same data. It computes or reads summary figures in Python (totals, returns, Sharpe ratio, beta, top holdings) and inserts them, already formatted, into the prompts for Anthropic's Excel (`xlsx`) and PowerPoint (`pptx`) skills:

```python
top_holdings = portfolio_df.nlargest(5, "market_value")

prompt = f"""
- Total portfolio value: ${portfolio_data["total_value"]:,.2f}
- Sharpe Ratio: {portfolio_data["performance_metrics"]["sharpe_ratio"]:.2f}
"""
```

`portfolio_df` is the pandas table of holdings, and `portfolio_data` is the loaded portfolio dictionary. Emeka can reference the same variables in the workbook prompt and the deck prompt. The notebook requires Anthropic's Python SDK 2.0.0 or later.